**An updated `node.exe` the sandbox cannot read**

After `node.exe` in `Programs\nodejs` is updated, a shim is added to `%LOCALAPPDATA%\pnpm`, or a new tool lands under `%LOCALAPPDATA%\Programs`, sandboxed Windows commands cannot read the new item. These directories have their children granted one by one, so later arrivals have no entry. The fix is to close all sandbox sessions and then run `srt-win profile grant`, `grantWindowsProfileRead()`, `windows-install` or `/sandbox install`. Nothing refreshes automatically: the grant still counts as current, and `initialize()` repeats it only for an outdated or incomplete state. This limit applies to the profile read grant in the Windows alpha of the Anthropic Sandbox Runtime (srt).